**How the Claude 3.5 Sonnet judge treated extra detail**

Claude 3.5 Sonnet, the judge in the recorded end-to-end evaluation of the Claude Cookbook guide to retrieval augmented generation (July 2, 2024), compared each Generated Answer with a reference Correct Answer and accepted answers that conveyed the reference's core substance. Added detail did not count against an answer as long as it contradicted nothing in the reference. For example, an answer about creating multiple test cases covered the 'Add Test Case' button and filling in variable values, then added points about running the evaluation suite; the judge returned `<is_correct>true</is_correct>`.